**Worked example: a web app with an API and a frontend**

Suppose a developer who has installed Anthropic's Engineering plugin, from the GitHub repository anthropics/knowledge-work-plugins, is building a web application made of API endpoints and a browser interface. The developer asks, "What tests do we need for this app?"

That wording matches "what tests do we need", one of the trigger phrases of the plugin's `testing-strategy` skill. Starting with "how should we test", "test strategy for", "write tests for" or "test plan" would match too, and the skill also covers any request for help with testing approaches, coverage or test architecture.

*The API side.* The skill splits API endpoint testing three ways. The app's business logic is assigned unit tests. Its HTTP layer is assigned integration tests. Consumers of the API are covered by contract tests, which check the interface those consumers rely on.

*The browser side.* Four kinds of testing apply to frontend code under the skill: component tests, interaction tests, visual regression (catching unintended changes in appearance) and accessibility.

*The overall mix.* The skill's testing pyramid, a three-level model of how many tests of each kind to have, sets the proportions. Unit tests are the widest level because they are meant to be many, fast and focused, and the business-logic tests belong there. The HTTP-layer tests fall in the middle level, which holds some integration tests of medium speed. The narrow top is reserved for end-to-end (E2E) tests, of which the app would have only a few, since they are slow but offer high confidence.